**Q: I'm a developer on a busy team and want Claude reviewing our pull requests soon. What's the quickest route, and can I switch it on myself?**

The managed Code Review service is the fastest way to get Claude reviewing pull requests. Whether you can turn it on depends on your role: an Owner of your Claude organization enables the service and selects the repositories it covers. If you aren't an Owner, ask the person who is and tell them which repos you want included. The alternative is running the claude-code-action in your own CI, which suits teams that need control of the pipeline or want API calls routed through their own cloud agreement. With either setup, branch protection should still require a code owner's approval.